**One of our project tag values got archived. Re-adding it with a POST unarchives it, right?**

No. In the beta organization reference for the Claude API, the Add Project Tag Value endpoint adds a value to a tag key's list, but a value that is already on the list comes back unchanged. An archived value that is already on the list therefore stays archived after you call:

```
POST /v1/organizations/apps/project_tag_keys/{project_tag_key_id}/values
```

Getting the value back in the response doesn't tell you that it is unarchived. Check the `archived_at` field in the response to find out whether the value that Add Project Tag Value returned is still archived.